**Incident review: the plugin that kept appearing in Slack**

This illustrative review concerns Claude Tag and the Claude Tag API (beta, Claude Enterprise organizations only). A Claude Tag Bundle loads plugins into Claude's sessions in the Slack channels and workspaces it's attached to.

*What happened.* An admin wanted an outdated plugin gone and changed its installation settings to `not_available`. It continued to load. The team then removed it from one Bundle through the API, and the next pipeline run added it back.

*Finding 1: installation settings weren't enough.* A Bundle that holds a plugin can go on loading it when the plugin is `not_available`. The same is true when the plugin is limited to a group of members.

*Finding 2: the steps ran in the wrong order.* The plugin should leave every list that a pipeline sends before anything else changes. Next comes listing all Bundles, reading each one's plugins, noting which hold the plugin, and removing it from each. Where the API refuses because it can't change a Bundle, the removal is done in claude.ai.

*Finding 3: Bundles weren't the only attachment.* A member had added the plugin to one channel, which the Bundle sweep missed. A sweep can miss attachments to all of Slack, to a workspace, or to a channel where an admin or member added the plugin. These are removed in claude.ai.

*Two notes from cleanup.* One Bundle's `plugin_ids` held a deleted plugin; such entries don't load and can be sent back in an update, so the team left it in. A session that was already running still had the outdated plugin, which can happen even after removal everywhere.